Work that is tracked outside the main turn, such as a remote agent, a subagent launched through the Agent tool, a Monitor watch or a Bash command sent to the background, counts as a background task in the Python Agent SDK. Its start is announced by a `TaskStartedMessage`, which inherits from `SystemMessage`. Don't connect the name with the `Task`-to-`Agent` tool rename, because the two have nothing to do with each other.

```python
@dataclass
class TaskStartedMessage(SystemMessage):
    task_id: str
    description: str
    uuid: str
    session_id: str
    tool_use_id: str | None = None
    task_type: str | None = None
```